**Q: My MCP client talks to several authorization servers. Could a malicious one get hold of credentials that came from a good one?**

That threat is called a mix-up attack, and it is described in RFC 9207 Section 1. The attacker controls one of the authorization servers that your client interacts with and attempts to have the client send it an authorization code or token issued by a different, honest authorization server. The Model Context Protocol (MCP) authorization specification, version 2026-07-28, lists this attack among the security considerations for MCP implementers. The required mitigation is specified in the part of the MCP authorization specification titled "Authorization Response Validation", which is what your client needs to implement.